**I like to know what's coming up before the week starts, such as who reports earnings and who's going public. Can Claude track that sort of thing through Twelve Data, and can it narrow down a list of instruments for me?**

It can do both. With the Twelve Data connector, Claude can monitor earnings calendars, IPO (initial public offering) calendars, dividends, splits and market movers. The earnings calendar addresses your question about who reports, and the IPO calendar addresses the one about new listings. For narrowing things down, the connector can search and filter instruments by three criteria: exchange, type or country. You could ask in plain English for instruments from one country or on one exchange, and the connector builds the parameters for that request.